`sshHostAllowlist`, the managed settings key that limits Claude Desktop SSH sessions to approved hosts, leaves users several ways to reach another host. The Claude Code CLI and IDE extensions don't read the key. It also doesn't restrict `ssh` commands that Claude runs through the Bash tool during a session. A `ProxyCommand` setting is a third example: allowing a name allows whatever the `ProxyCommand` in that name's `Host` entry in a user's SSH config connects to.